**Tool loop finished. How do I print Claude's actual answer?**

*I have a `BetaMessage` from the Anthropic Java SDK and `content()` is a list of mixed blocks. Do I need `instanceof` checks?*

Stream the blocks and let `flatMap` do the filtering. Each content block in the beta API types has accessors such as `text()` and `toolUse()`, and calling `.stream()` on one keeps only the blocks of that type. To print the final text:

```java
response.content().stream()
    .flatMap(contentBlock -> contentBlock.text().stream())
    .forEach(textBlock -> IO.println(textBlock.text()));
```

The same pattern pulls out tool calls while the loop is running:

```java
response.content().stream()
    .flatMap(contentBlock -> contentBlock.toolUse().stream())
    .forEach(toolUseBlock -> IO.println(toolUseBlock.name()));
```

`IO.println()` follows the JDK 25 style. The SDK supports Java 8 and later, and on an earlier JDK you replace it with `System.out.println(...)`.